`read_call_count`, `write_call_count` and `unclassified_call_count` classify connector tool calls in results from Get Connector Usage (`GET /v1/organizations/analytics/connectors`), a beta Claude API endpoint for Claude Enterprise organizations that needs a `read:analytics` key. The first counts calls whose trusted read-only annotation marked them read-only, the second counts calls it marked not read-only, and the third counts calls with no trusted annotation. Each call recorded on a classified surface lands in exactly one bucket, so the three add up to the day's classified calls. They count calls, not distinct users.